`ONBOARD.md` is a file in Anthropic's oncall-kit repository on GitHub (anthropics/oncall-kit), a kit for putting Claude in a team's incident channel. It is a one-page guide titled "You've joined a channel with a Claude on-call agent", written for the engineer who did not set the agent up. Everything the guide describes works from the channel itself, so that engineer never needs to open the repository unless they want to.